**Got a `message` back from Claude in Python. Where's the actual text?**

It lives inside `message.content`. The Anthropic Python SDK's `client.messages.create(...)` returns output as content blocks, each labeled with a `type`. Loop over them, keep the ones whose `type` equals `"text"`, and read their `text` attribute:

```python
from anthropic import Anthropic

client = Anthropic()

message = client.messages.create(
    max_tokens=1024,
    messages=[{"role": "user", "content": "Suggest a name for a cat."}],
    model="claude-opus-5-6",
)

for block in message.content:
    if block.type == "text":
        print(block.text)
```

Printing `message.content` itself shows the blocks rather than just the words. The `block.type == "text"` check is what limits your loop to the reply text.